The warm-tone instruction for Claude Sonnet 5 is two sentences long and suits products whose voice is warmer or more conversational:

```text
Use a warm, collaborative tone. Acknowledge the user's framing before answering.
```

Its first sentence sets the tone. Its second asks the model to recognize how the user put the question before giving an answer. The instruction is one example of adjusting a style prompt after checking it against Claude Sonnet 5's baseline, since prose style might shift with any new model.